Building a self-service infrastructure portal, embedding Pulumi inside an application and orchestrating multiple stacks in code are topics that one skill in the Pulumi plugin for Claude is meant to handle. The broader question of how to run Pulumi programmatically is also a reason to load it. The plugin calls this skill `pulumi-automation-api`.